**Months after linking our AWS account in Anthropic's Verification Portal, we turned on Claude Platform on AWS. Do I need some new kind of link? And can I roll it back if I change my mind?**

No new kind is needed. A linked AWS account covers Claude Platform on AWS just as it covers Amazon Bedrock. Because your setup came after the link, use a refresh: open the account on the portal's **Linked accounts** page and click **Refresh**. That verifies the account again and links its new Claude Platform organization to yours. The button appears only for an AWS account or Google Cloud project linked with the standard link steps.

As for rolling back, you can't undo that link yourself. Check for reasons to wait before clicking, as you would before linking an account.